The query behind a web search, or the code passed to the code execution tool, survives in the `input` of the tool call when a Claude Enterprise organization reads a local session transcript (a session on a user's machine) through the Claude Compliance API. The non-text items that came back do not survive. The tool result block is marked `truncated: true`, and those items are swapped for a single entry, `[N non-text item(s) not shown]`.